Delegation instructions that stay in force across sessions tell a model to pass work to subagents, the helper agents it can start. They are not limited to the system prompt, because skills and agent files can hold them too. Read all of those files ahead of a migration to Claude Fable 5.2. If testing shows that Claude Fable 5.2 delegates too much, remove the lines you no longer need.